**For years my approach has been to give the model a set number of tokens to reason with. What's the Claude Sonnet 5 way to control how much it thinks?**

A fixed allowance is no longer available. That approach, manual extended thinking, looked like this:

```text
thinking: {type: "enabled", budget_tokens: N}
```

It was deprecated on Claude Sonnet 4.6 and is removed on Claude Sonnet 5, where the request comes back as a 400 error.

The replacement is adaptive thinking combined with the effort parameter. Adaptive thinking is already on for any Claude Sonnet 5 request that omits the `thinking` field. Effort, which trades intelligence against token spend, takes `low`, `medium`, `high` (the default), `xhigh` or `max`. Remove the budget from your requests, then choose the effort level that suits the workload.